A new hire at a sewing machine retailer has been handed the job of sorting repair, shipping and tutorial questions automatically. She understands the idea of asking Claude for each ticket's intent, but she learns best from code she can read, and she is unsure how to measure whether her sorter is any good.

The classification recipe covers both needs. It offers more example code and detailed guidance on evals (evaluations of how well the classifier performs), and it is available at https://platform.claude.com/cookbook/capabilities-classification-guide. A ticket router is a classification task, so the material applies to her project.

The same recipe details an approach for highly variable tickets: using a vector database to retrieve the most relevant examples for a given query by similarity search. That approach has been shown to improve performance from 71 percent accuracy to 93 percent accuracy.